An indie game studio has tuned the Claude-powered tool that localizes its character dialogue, and the developer wonders where the written summary should live. He would like the change merged through a pull request.

At the end of an eval hill-climb (the loop of improving a Claude app against a fixed eval), a short text report is produced in parallel with the final `narrative.md` and `report.html`. Because he wants a PR, the report goes in the PR description. Without one, it would be a markdown file.

The text report is a companion to `report.html`, never a replacement or a copy. For per-case detail it points to `report.html`, which offers transcripts when built as the full viewer and trace files when built as the lite version. Sample dialogue exchanges stay there, and the PR description links to them instead of repeating them inline.